A supervising attorney taking over a family law clinic mid-year has not yet decided what students may send on their own. She wants to know the starting rule for anything that reaches a client.

The review-gates step of `/legal-clinic:build-guide`, a skill in the legal-clinic plugin of the anthropics/claude-for-legal repository, addresses this. A review gate says whether a piece of work product goes through the supervisor. The skill asks: "Which work product needs your review before it goes to a client? Which can students send directly? Default: everything client-facing needs review."

The default therefore routes all client-facing work to her. The skill tells Claude to present the options as a table, with work product in one column and the gate in the other, which she fills in. Some gates are fixed to the supervisor, and the routine ones are hers to configure.